# Design note: limiting and measuring spend in a Claude Agent SDK app with subagents

**Context.** The app resumes sessions across `query()` calls, lets users send `/clear`, and allows the agent to spawn subagents.

**Budget scope.** `maxBudgetUsd` in TypeScript, or `max_budget_usd` in Python, counts what the current `query()` call spends and nothing more. Two consequences follow. Totals restored from a resumed session are not charged against it, even though `total_cost_usd` on the result message does include the session's earlier spend, so the reported total and the budgeted amount can differ on a resumed call. A `/clear` also starts the budget over. The setting therefore doesn't act as a cap across a session's whole history.

**Subagent limits.** Requests made by subagents flow into `total_cost_usd`. The way to bound their contribution is to set depth, concurrency, and spend limits on the query.

**Token reporting.** The dashboard reads `modelUsage` (`model_usage` in Python) from the result message, which is `SDKResultMessage` in TypeScript and `ResultMessage` in Python. That field counts subagent requests alongside the top-level loop and breaks them down by model. The `usage` field was rejected for this purpose: it sees only the top-level agent loop, so it undercounts once any nesting occurs.

**Use of cost figures.** `total_cost_usd` estimates the cost of all the call's steps so far, and the SDK computes it on the client. The app displays it as an approximate figure for developers. It is not authoritative billing data, so no end-user invoice or financial decision is driven by it.